**Keeping a reference for restoring access in Claude Enterprise**

If a migration to role-based permissions goes wrong in a Claude Enterprise organization, the admin needs a reference to work from when restoring members' access. That reference has to be created ahead of time, before any changes are made. The way to get it is to back up the member list by exporting the current members as a CSV from Organization settings > Members.